**claude.ai login and the Claude Agent SDK**

claude.ai login and claude.ai rate limits are not something third-party developers may offer in their products unless Anthropic has previously approved it. The restriction includes agents built on the Claude Agent SDK. A developer without that prior approval should authenticate by the API key methods instead of offering claude.ai login in the product.